`dangerouslyAllowBrowser` is a client option of the Anthropic TypeScript SDK (`@anthropic-ai/sdk`). Setting it to `true` enables the SDK in web browsers, where support is off by default so that API credentials are not exposed.

```typescript
const client = new Anthropic({
  dangerouslyAllowBrowser: true
});
```

The option does not override every restriction. Certain organization and workspace settings, zero data retention (ZDR) among them, continue to block Claude API requests that come from a browser, and those requests fail with a 401 error.